**Q: I run a mix of projects: a few plain HTML sites, a Node app and some WordPress work. What can the Hostinger Connector plugin put online for me from Claude Code?**

The Hostinger Connector plugin offers one-prompt deployments, meaning a single request to Claude starts the deployment. They cover static sites, Node.js apps, full WordPress site imports, and WordPress plugins and themes. Node.js apps are built on Hostinger. One further item carries a plan condition: static and PHP sites on the Agency Plan. For your mix, the HTML sites fall under static sites, the Node project under Node.js apps, and the WordPress work under whole-site imports or plugin and theme deployments. A request such as "deploy my static site to Hostinger" is the kind of prompt the listing suggests.